Once a document passed to Claude runs past 20k tokens, it helps to change the order of work: verbatim passages get extracted first, and the main task comes second. Claude's answer is then tied to the real text, so statements that are false or that conflict with the document (hallucinations) become less frequent. The approach is called factual grounding with direct quotes.